**What URL and method do I use to archive a tunnel certificate on the Claude API?**

Send a POST request to the Archive Tunnel Certificate endpoint, which belongs to the Claude API's Tunnels API:

```
POST /v1/tunnels/{tunnel_id}/certificates/{certificate_id}/archive
```

Replace `{tunnel_id}` with the tunnel's ID and `{certificate_id}` with the ID of the certificate being archived. The request also has to carry the header `anthropic-beta: mcp-tunnels-2026-06-22`, because the Tunnels API requires it. Bear in mind that the Tunnels API is in research preview, so this endpoint may change without a deprecation period.